A client tries to watch a subagent's text form in real time on a Claude Managed Agents thread stream and gets a 404, although the session ID, thread ID and path all check out. The remaining cause is a request with no managed-agents beta header, because thread endpoints are gated behind the beta and are absent without one. The header that event deltas require is `managed-agents-2026-04-01`.